**One Iteration of the Claude SDK Tool Runner, in Slow Motion**

Picture a travel assistant built on the Claude Messages API with a single custom tool, `get_weather`. Its code hands the tool to the tool runner, a beta helper in the Claude SDKs that performs the agentic loop, meaning the repeated exchange in which Claude asks for tools and receives their output.

An iteration starts when the runner calls the API. The reply contains a request to use `get_weather`, and the runner detects it. Before the function executes, the runner yields the assistant message to the application. That ordering gives application code a place to step in, and it makes error interception, result modification, and per-turn retries or parameter changes available without a hand-written loop.

The tool result can also be examined before Claude receives it. The helper for this is `generate_tool_call_response()` or `generateToolResponse()`, depending on the SDK. If the weather lookup failed, the application sees the error here and chooses between stopping early and handling the failure itself. A successful result can be mutated on its way back as well. The application might trim a verbose forecast to the fields it needs, or add `cache_control` to the result so that prompt caching applies to it.

Finally the runner feeds the result to Claude and calls the API again. The cycle repeats until Claude produces a message with no tool calls.

All of these intervention hooks belong to the SDK. They are helper features of the client library, and the Claude API has no separate request parameters that correspond to them.